**A teammate told me to close all but one Claude Code session before my laptop sleeps, or they'll all get logged out on wake. Is that still true?**

That advice matches a problem in versions before Claude Code v2.1.211. In those releases, waking the machine from sleep could cause two sessions to renew with the same token. That revoked the saved login, and every open session prompted for a new login at once.

Parallel sessions on one machine share a saved login and coordinate renewal so that just one process refreshes the token at a time. Check which release you have:

```bash
claude --version
```

If the number is lower than 2.1.211, you're on a version affected by the sleep behavior. Running `/login` re-authenticates after a logout.